**Q: Let me check I have this straight: a Zoom token from the server-to-server flow covers the whole account, while one that a user approved is tied to that user?**

That is right. According to the OAuth flows guide in the Zoom plugin of Anthropic's knowledge-work-plugins repository, Server-to-Server (S2S) OAuth gives account-wide access, and so does the Chatbot flow. User OAuth and Device Flow give per-user access.

The split matches whether a person is involved. The two account-wide flows need no user interaction, and the two per-user flows are the ones in which a user authorizes the app. Account-wide does not mean unrestricted in the Chatbot case, since the guide limits that flow to Team Chat bot operations and primarily the `imchat:bot` scope.